**Does adding system context mid-session overwrite the agent's prompt?**

No. In Claude Managed Agents (beta), the top-level system prompt comes from the agent definition, through a field named `system` (Ruby uses `system_`, while C# and Go use `System`). Context sent later in a session, on a model that supports mid-conversation system messages, leaves that prompt unreplaced. The server places the new text in the session's system context as an additional turn with `role: "system"`. The event with this appending behavior is `system.message`.